**Q: Do we need a separate Claude apps gateway for each team if payments and search should hit different AWS accounts?**

One gateway handles it. In `gateway.yaml`, list an upstream per team and give each a `groups` list of groups from your identity provider (IdP). Only developers in a listed group reach that upstream, on the first try and on failover.

```yaml
upstreams:
  - name: bedrock-payments
    provider: bedrock
    region: us-east-1
    auth: {}
    assume_role:
      role_arn: arn:aws:iam::111111111111:role/claude-gateway-bedrock
    groups: [payments-eng]
```

Add a similar entry for the search team. Every provider accepts `groups`, and it requires Claude Code v2.1.314 or later on every gateway replica. An upstream with no `groups` list is open to everyone, so list it last.